Listing workspaces, loading a workspace and getting a workspace's context are the three actions spelled out in the tool names `list_workspaces`, `load_workspace` and `get_workspace_context`. Together they form the workspace tools of the Funnel plugin for Claude, whose claude.com marketplace listing describes it as cross-channel marketing analytics across 600+ connectors.